A QA engineer is writing automated tests for a tool that reads organization configuration, and he wants a couple of entries he can count on finding no matter which organization the test runs against. The tool calls the Claude Compliance API at `GET /v1/compliance/organizations/{organization_id}/settings`. Many settings are poor candidates, because the response omits any setting that the organization's administrators cannot change. Two are dependable: the HIPAA compliance setting and the Access Transparency setting are always included. Both report a compliance arrangement with Anthropic, the category exempt from the omission rule. His test can assert that the two entries are present, but it should not assume their values, since each one reports whether the arrangement is in place at the organization level.